# What the API leaves to your code in Claude async tools

Async tools on the Claude Messages API (Claude Opus 4.8 and newer models, such as `claude-opus-5-6`) let you answer a slow custom tool call with a `status: "running"` result and send the output afterwards. The API reads a call's state from the conversation alone. Three duties therefore fall to the application, shown here for an agent that runs a database migration rehearsal and then a release.

**The clock.** Suppose the wait tool, which Claude calls when it has nothing else to do or say until a result arrives, is declared with a half-hour ceiling:

```json
{ "type": "wait_20261101", "name": "wait", "max_wait_seconds": 1800 }
```

The value limits one wait and must be a whole number of seconds in the range `1` to `86400`. Claude learns the number from the API, but no timer on the API side enforces it. Your loop decides when a held `wait` call has reached 1800 seconds.

**The ending.** A call ends when you send a result that says so. For a rehearsal that finishes, send a late `tool_result` with `status: "completed"`. A block that omits both `status` and `is_error` carries the identical meaning.

**The gate.** Claude isn't paused during the rehearsal, so a call to the release tool can arrive before the rehearsal has passed or a person has approved. Check those conditions in your own code, against state that you hold:

```python
def release(job_state):
    if not (job_state.rehearsal_passed and job_state.approved):
        raise RuntimeError("Release blocked: rehearsal or approval is pending.")
```

Keep `rehearsal_passed` separate from the call's status. `completed` reports that the call has ended, and whether the migration looked healthy is something your code determines from the job's output, without relying on Claude's reading of it.